Does changing how long a prompt stays cached affect answer quality? In Anthropic's test it did not: a small bug-report triage agent, given artificial pauses before some turns to mimic a human's delay, kept its accuracy inside run-to-run noise at every setting measured. The same work covered calls that keep Claude's 5-minute prompt cache warm. Existing entries on Claude Haiku 5.5, Claude Sonnet 5.5, Claude Opus 5.5 and Claude Fable 5.1 were refreshed by `max_tokens: 0`, although the keep-alive cost figures for Sonnet 5.5 and Opus 5.5 rest on `max_tokens: 1` requests.